A daily limit of $500.00 with 12,050.5 cents spent so far appears in the Claude API as `"amount": "50000"` and `"period_to_date_spend": "12050.5"`, alongside `"currency": "USD"` and `"period": "daily"`. Money is written as a string in the currency's minor unit; the spend figure may have up to three decimal places and reads `"0"` when the spend reading is temporarily unavailable. This format belongs to List Effective Spend Limits, `GET /v1/organizations/spend_limits/effective`, which works for Claude Enterprise organizations but not Claude Console ones.